A month after setup, a bank's in-house counsel gets approval for a paid feed of regulatory updates. Her monitor had listed that provider as missing, and she needs to link it and have the tool notice.

The cold-start-interview skill of the `regulatory-legal` plugin in Anthropic's claude-for-legal repository gives example instructions for a feed provider that isn't connected. In Claude Cowork, the path is Settings → Connectors → Add → [provider] → sign in. In Claude Code, she adds the provider's MCP to her config or does it via `/mcp`.

Once the connector is set up, she re-runs the skill with a flag:

```
/regulatory-legal:cold-start-interview --check-integrations
```

With that flag, the skill skips the interview, repeats only the connection check, and rewrites the `## Available integrations` table in her configuration.